`type: "custom"` identifies an entry in a Claude Managed Agents agent's `skills` array as a custom skill, meaning one created in your organization through the Skills API. For this type, `skill_id` carries the skill ID from that API, for example `"skill_abc123"`. This differs from pre-built Anthropic skills, which are referenced by a name such as `"xlsx"`. A Python entry reads:

```python
{"type": "custom", "skill_id": "skill_abc123", "version": "latest"}
```